Authorized notes, research or a brief can serve as the input when a deck needs its storyline worked out. From any of these, according to its Claude marketplace listing, one skill in the Presentations & Slides Design - Automations.app plugin constructs a story arc, a slide narrative that is coherent and a slide outline oriented toward action. The plugin calls this skill presentation-story-architecture.